**Q: I'm new to the Python Agent SDK. I'd like to mark some conversations for review and pull up just those ones tomorrow. How would I do that?**

Do it in two steps with the `claude-agent-sdk` package. First, label a session with `tag_session()`. Later, call `list_sessions()` and compare each result's `tag` field with your label in ordinary Python code. `list_sessions()` sorts newest first, so `limit=1` gives you the latest session:

```python
from claude_agent_sdk import list_sessions, tag_session

# Tag the most recent session
sessions = list_sessions(directory="/path/to/project", limit=1)
if sessions:
    tag_session(sessions[0].session_id, "needs-review")

# Later: find all sessions with that tag
for session in list_sessions(directory="/path/to/project"):
    if session.tag == "needs-review":
        print(session.summary)
```

The loop prints `summary`, the display title, of every session in that project carrying the `needs-review` tag.